**Our law firm wants to put client names into the tags we use to track Claude project spend. Will only admins see those?**

No. With project tags, a beta feature on Claude Enterprise plans, both the tag name (the category, such as `client_matter`) and its values (the codes themselves) are visible to all users in your organization. Viewing the spend report takes a specific role: Primary Owner, Owner, or a custom role with Analytics view and Billing view access. That restriction covers the spend numbers and does not hide the tag names or values. Keep sensitive information out of both. If a client's name is something you wouldn't show every colleague, use a client-matter number as the value.